Adding Claude API access to a Java build takes one dependency entry. With Maven, put this in the `<dependencies>` element of `pom.xml`:

```xml
<dependency>
  <groupId>com.anthropic</groupId>
  <artifactId>anthropic-java</artifactId>
  <version>3.27.0</version>
</dependency>
```

With Gradle, the equivalent line belongs in the `dependencies` block of `build.gradle.kts`:

```kotlin
implementation("com.anthropic:anthropic-java:3.27.0")
```

The number 3.27.0 is the version that the quickstart uses, so look on Maven Central for the current one. Both entries resolve to the Anthropic Java SDK, published there as `com.anthropic:anthropic-java`.